An auction platform wants its bidding-desk assistant to run faster during live sales. The team keeps agents on several Opus versions and two platforms, and plans to flip the same switch on all of them.

That switch is `speed: "fast"` in the `model` config object of Claude Managed Agents (beta), and support varies:

| Model | Fast mode in Managed Agents |
| --- | --- |
| Claude Opus 5.5 | Claude API and Claude Models on Google Cloud (Anthropic managed) |
| Claude Opus 5 | Claude API only |
| Opus 4.7, Opus 4.8 | Removed; `speed: "fast"` returns an error |

```python
model={"id": "claude-opus-5-5", "speed": "fast"}
```

Agents on Opus 4.7 or Opus 4.8 must move to a supported model first. Claude Opus 5.5 is the choice that covers both platforms. This table describes Managed Agents only, not Messages API requests.